SharedArrayBuffer, a web API that gives JavaScript shared memory, is not needed for basic meeting functionality or for WebRTC in the Zoom Meeting SDK for Web. The Zoom plugin in Anthropic's knowledge-work-plugins repository notes that the SDK still works when it is absent, with limited features. In that case video is held to standard definition, gallery view may show fewer participants, virtual backgrounds are unavailable, and some performance features are degraded.